The `pulumi-automation-api` skill, part of the Pulumi plugin for Claude, is meant for questions about running Pulumi programmatically. Its description says to load it when a user asks how to do that, how to embed Pulumi in an application, how to orchestrate multiple stacks in code, or how to build a self-service infrastructure portal.